**`YUVRawDataI420`**

`YUVRawDataI420` is the frame object that the Zoom Video SDK for Windows passes to `onRawDataFrameReceived` when an application subscribes to raw video. It reports its dimensions through `GetStreamWidth()` and `GetStreamHeight()`. Its three planes, Y, U and V, are read with `GetYBuffer()`, `GetUBuffer()` and `GetVBuffer()`. The Zoom plugin's Windows Video SDK skill reads them like this, where `data` is a `YUVRawDataI420*`:

```cpp
int width = data->GetStreamWidth();
int height = data->GetStreamHeight();

char* yBuffer = data->GetYBuffer();
char* uBuffer = data->GetUBuffer();
char* vBuffer = data->GetVBuffer();
```